Code that deletes Admin API keys through the Anthropic TypeScript SDK lost its endpoint on 2026-12-21, when version 1.24.0 removed it. Deletion had been introduced one week earlier, on 2026-12-14, in version 1.21.0. The earlier release also made it possible to read, update and list Admin API keys, to narrow the API key list by principal or type, and to use the new `key_type`.